In the Anthropic Python SDK, `output_format` is the argument of `client.messages.parse()` that carries the schema for structured outputs, the feature that makes Claude's response follow a JSON schema. Its value here is a Pydantic `BaseModel` class. The same call also takes `model`, `max_tokens` and `messages`, and `client` is created with `Anthropic()`.

```python
from pydantic import BaseModel

client = Anthropic()


class APIResponse(BaseModel):
    status: str


response = client.messages.parse(
    model="claude-opus-5-6",
    max_tokens=1024,
    output_format=APIResponse,
    messages=[
        {
            "role": "user",
            "content": "Write an API response: the order was accepted.",
        }
    ],
)
```